**Contact Center Architecture and Lifecycle (Zoom plugin)**

"Contact Center Architecture and Lifecycle" is a document in the partner-built Zoom plugin, a Claude plugin for planning, building, and debugging Zoom integrations. It lives under `skills/contact-center` in Anthropic's knowledge-work-plugins GitHub repository. The document defines a stable architecture pattern meant to work across Zoom Contact Center app, web, and mobile integrations. That pattern has four layers: Integration Surface, Engagement State Layer, Channel Service Layer, and Persistence Layer.